Elena, a sales enablement lead, rolled out new messaging a month ago and cannot tell who has practiced it. Her call recordings show only what already went wrong.

Anthropic's case study of Yoodli, an AI roleplay platform built on Claude, describes this as the situation before AI practice simulations. Training relied on classroom sessions, recorded examples and occasional manager-led practice. Roleplays took significant manager time, and feedback quality varied with the coach. Call analytics reviewed conversations afterward but offered no scalable way to practice beforehand. Enablement leaders had little visibility into who had practiced, how well they performed, or whether new messaging was being adopted.

Yoodli CTO Derek Sessions put it this way: "Too often, reps learned how to handle critical conversations through real experience on live customer calls rather than structured, repeatable practice."